**Q: Am I right that when the `modernize-assess` subagents report debt and security problems, any passwords they find come back masked?**

Yes, both agents are told to mask them. In the deep-analysis step of `modernize-assess`, from Anthropic's code-modernization plugin for Claude Code, the second `legacy-analyst` looks for dead code, deprecated APIs, duplication, god objects, missing error handling and hardcoded config. It returns the top 10 items by remediation value, each with file:line and with credential values masked.

The `security-auditor` scans for injection, auth weaknesses, hardcoded secrets, vulnerable dependencies and missing input validation. It returns a table tagged by CWE (Common Weakness Enumeration) with file:line and severity. Every credential appears as file:line plus a 2–4 character preview, never the value.